A strategy consultant is building a picture of a client's rivals from what those companies publish about themselves. He expects a large pile of material and wants to know what tools exist for finding documents and seeing how they are categorized.

The Aiera plugin in the Claude marketplace gives access to Aiera's financial data APIs, and its description names company publications among that data. It lists four company document tools:

```
find_company_docs
get_company_doc
get_company_doc_categories
get_company_doc_keywords
```

The first is named for finding documents and the second for getting a single one. The other two concern document categories and document keywords, which speak to his question about how the material is organized. In all four names "document" is shortened, to `docs` in the first and `doc` in the rest. Filings have their own tools in the Aiera plugin, `find_filings` and `get_filing`.